A head of data science has years of predictive models behind him, yet each client project still feels handmade. He wonders whether the missing piece is simply a more capable model.

JAKALA, a data and AI company in Milan, faced a similar question, as told in Anthropic's case study. For more than a decade it had developed hundreds of AI/ML models in-house, including propensity models, segmentation, marketing mix modeling, geospatial analytics, and recommendation systems. Turning that work into one repeatable delivery model across regulated industries required a reasoning engine that enterprise customers could trust. Marco Di Dio Roccazzella, Global Managing Director of JAKALA's Data and AI Business Line, put it this way: "The bottleneck was not model availability. It was model trustworthiness inside multi-step agentic workflows at enterprise scale." JAKALA later chose Claude as that engine.